The Claude Enterprise Analytics API, which reports per-user engagement, usage, and cost across Claude surfaces including Claude Code, is set up by a Primary Owner on the Enterprise plan. The Primary Owner opens **Organization settings > API** at claude.ai/admin-settings/api-access, switches on the **Analytics API** toggle, and creates a key that has the `read:analytics` scope. The Teams plan doesn't have this API.